Six areas of work appear under the heading that explains what one Claude marketplace credit offering is for: market analysis, investment research, ratings advisory, relationship management, risk management and credit analysis. They range from judging the credit health of a single entity to reading conditions across a whole market. The offering listed for these six uses is Moody's Credit MCP.